**Annotated transcript: a config edit with the Claude API code execution tool**

The code execution tool gives Claude two sub-tools: `text_editor_code_execution` for viewing, creating and editing files, and `bash_code_execution` for shell commands. This example follows one session and shows what each step returns.

1. *A view of a missing file.* The text editor is pointed at a path that isn't there. View and edit operations on a nonexistent file fail with the error code `file_not_found`, which belongs to the text editor.

2. *A successful view.* The `text_editor_code_execution_view_result` holds `file_type`, `content`, `num_lines`, `start_line` and `total_lines`.

3. *An edit.* Replacing one line produces this result, where `lines` is in diff format:

```json
{
  "type": "text_editor_code_execution_str_replace_result",
  "old_start": 3,
  "old_lines": 1,
  "new_start": 3,
  "new_lines": 1,
  "lines": ["-  \"debug\": true", "+  \"debug\": false"]
}
```

4. *A new file.* The `text_editor_code_execution_create_result` has one field, `is_file_update`, which says whether the file already existed.

5. *A shell command.* The `bash_code_execution_result` reports `stdout`, `stderr`, `return_code` (0 means success, anything else means failure) and `content`. The `content` list has an entry for each file that the command left in `$OUTPUT_DIR`, and the entry's `file_id` retrieves the file through the Files API.

6. *A command that prints too much.* Bash has its own error code, `output_file_too_large`, for output over the maximum size. Errors arrive inside the tool result block, as content with an error type and an `error_code`:

```json
{
  "type": "bash_code_execution_tool_result",
  "tool_use_id": "srvtoolu_01VfmxgZ46TiHbmXgy928hQR",
  "content": {
    "type": "bash_code_execution_tool_result_error",
    "error_code": "output_file_too_large"
  }
}
```